"At a glance" is the first part of an English language arts plan built by Anthropic's `k12-lesson-plan-creation` skill. It quotes the academic standard verbatim in a `special` callout, and this is the plan's one verbatim quote; everywhere else standards go by code plus a short gist. It also carries a one-line lesson arc naming the phases with minutes, the anchor text (title + genre + Lexile if known, or a [suggested] flag), and a materials list that names each item plainly, as in "Picture cards, 18".